Reviewing the text of an Agent Skill for Claude means asking a few direct questions. Does every workflow have clear steps? Are the examples concrete instead of abstract? Is the same term used for the same thing from start to finish? Finally, does anything depend on a point in time? Such time-sensitive information should be removed from the Skill, or else kept only in a dedicated part called an "old patterns" section.